The day before a cooking masterclass, the instructor asks his assistant two things: who is confirmed, and who is still waiting for a decision. The assistant wants to pull both lists with a script.

The Zoom REST API lists the people signed up for a meeting, called registrants, with `GET https://api.zoom.us/v2/meetings/{meetingId}/registrants?status={status}`. The status is `pending`, `approved` or `denied`, and the list arrives in the response's `registrants` field. The Meeting Automation guide in the Zoom plugin, a partner-built Claude plugin in Anthropic's knowledge-work-plugins repository, wraps the call in a function whose status defaults to `'approved'`:

```javascript
async function listRegistrants(meetingId, status = 'approved') {
  // status: 'pending', 'approved', 'denied'
  const response = await axios.get(
    `https://api.zoom.us/v2/meetings/${meetingId}/registrants?status=${status}`,
    { headers: { 'Authorization': `Bearer ${accessToken}` }}
  );
  return response.data.registrants;
}
```

Calling `listRegistrants(meetingId)` answers the first question, and `listRegistrants(meetingId, 'pending')` answers the second.